**Effect of the spend limit DELETE call**

Calling `DELETE /v1/organizations/spend_limits/{spend_limit_id}` in the Spend Limits API clears a per-user override, the cap written for one Claude Enterprise member. Afterward the member inherits from the hierarchy: their group, seat-tier or organization default applies. One exception deserves a check before the call. If none of those levels has a default, the member's spend becomes unlimited. The request needs an Enterprise Admin API key with the `write:spend_limits` scope.